**`CLAUDE_RUNNER_ORDER_ID` as the workload key**

`CLAUDE_RUNNER_ORDER_ID` is the idempotency key, unique per spawn request, that a Claude Code `spawn-runner` hook should use for every workload name or dedup key. Switching to it from the session ID fixes a hook that leaves re-opened sessions (those messaged after their runner exited) stuck:

```bash
name="runner-${CLAUDE_RUNNER_ORDER_ID}"
```

A hook that waits needs a second change: it should exit as soon as the workload is submitted, since waiting delays its orchestrator's next hooks. On-demand runners are part of self-hosted environments, in public beta on Team and Enterprise plans.